**Decision guide: which log audits Agent Skills activity?**

Agent Skills are folders of instructions, scripts, and resources that Claude uses through the code execution tool, and the Skills API creates and deletes them. The right audit trail depends on the platform and on where a change is made.

**You want a record of Skills being created or deleted.** Use the Activity Feed of your organization's Compliance API. While the Compliance API is on, the feed captures creation and deletion of both Skills and Skill versions, whether the change comes from the Claude Console, a CLI sign-in, or a Developer API key. Set it up first: anything done while it is off goes unrecorded, and there is no way to recover it later.

**You run on Claude Platform on AWS.** Enable AWS CloudTrail data events to audit Skills API requests.

**You run on Claude Models on Google Cloud (Anthropic managed).** Enable Data Access logs in Cloud Audit Logs to audit Skills API requests. These logs may not show actions taken in the Claude Console. If people on your team work there, also turn on the Compliance API and read its Activity Feed for those actions.

Auditing is a separate question from retention. Logs tell you what happened to a Skill, whereas retention governs how Skill data is kept. Zero data retention (ZDR) arrangements do not extend to Agent Skills. Anthropic's standard data retention policy applies to Skill definitions and to execution data.